**Q: I'm writing error messages and "nothing here yet" screens for a small app. How does the frontend-design skill want those handled? I usually open with a friendly "Sorry!"**

The "Sorry!" would go. Anthropic's frontend-design skill, part of the claude-plugins-official repository, treats failure and emptiness as "moments for direction, not mood."

For errors, the skill asks for an explanation of what went wrong and how to fix it, written in the interface's voice instead of a person's. It adds two firm rules: errors don't apologize, and they are never vague about what happened.

Empty states, your "nothing here yet" screens, get one line of guidance: "An empty screen is an invitation to act." Such a screen should point the person toward something they can do.